A fund accountant sent investors a request for money they had committed, and the totals are still short. Some paid in full, some paid part, and a few may never have seen the notice. She needs to know who is outstanding before she starts phoning anyone.

A request of this kind is a capital call, and the capital-call-follow-up skill in the Juniper Square plugin for Claude is built to follow up on one in Juniper Square. It finds every investor who still owes money on the call, including partial payers, so someone who sent half the amount still appears. It also checks that the notice was published to each of those investors and whether they opened it. With that, the accountant can separate an investor who never got the notice from one who read it and has not yet paid.